**Q: So I typed my first question into the Ruby MCP tutorial client and it's just been sitting there for about 20 seconds. Is it frozen? Should I kill it?**

Leave it running. The first response from the Ruby client in the Model Context Protocol (MCP) "Build an MCP client" tutorial might take up to 30 seconds, and that delay is normal. During the wait, the server is initializing, Claude is processing your query, and tools are being executed.

Don't interrupt the process in this initial waiting period. At 20 seconds you're still within the expected range. Responses after the first one are typically faster, so the opening delay isn't a good guide to how the rest of the session will feel.